**Getting a fresh tab and its tab_id**

An empty browser tab, together with the tab_id that identifies it, can be obtained through one tool call in the Claude beta Messages API. Other browser tools such as `close_tab` and `read_console` take a `tab_id` to name the tab they work on. The tool that opens the tab and returns the identifier is `new_tab` in the `browser` toolset, with input type `BetaBrowserNewTabInput`.

```json
{
  "type": "tool_use",
  "id": "example-id-2",
  "input": {},
  "name": "new_tab",
  "toolset_name": "browser"
}
```